**Q: Is the `claude-code-plugins` marketplace still a thing? I heard Anthropic's plugins live somewhere else now, so I assumed it still lists them but pulls the code from the other repo. Right?**

That is correct. The `claude-code-plugins` marketplace in the anthropics/claude-code GitHub repository still lists Anthropic's Claude Code plugins. A marketplace is a place from which Claude Code can install plugins, using the `/plugin` command. What differs is where the installed plugins come from: this marketplace installs them from the claude-plugins-official repository (anthropics/claude-plugins-official), which is where Anthropic develops them. So the listing remains in anthropics/claude-code, while the plugins themselves are fetched from claude-plugins-official.